The torque tables behind a tractor dealership's service agent must stay as the engineers wrote them, and the developer wants to know how firm that guarantee is before picking a sandbox. Claude Managed Agents covers this with a memory store (public beta), persistent text files attached to a session, and the resource field `"access": "read_only"`.

Enforcement depends on the environment. On a cloud sandbox the mount is read-only at the filesystem level. On a self-hosted sandbox the restriction comes from the worker's `write` and `edit` tools and from the upload path, so a `bash` command can still alter the local copy under `/mnt/memory/<store-name>/`. If the files on disk must be unchangeable, the cloud sandbox provides that.

Memory stores are unavailable on self-hosted environments on Claude Platform on AWS or Claude Models on Google Cloud (Anthropic managed).